Marcus administers Claude for a logistics company on Claude Enterprise. Ten minutes before a meeting, his director asks what cap applies to people and how much they have spent this period. He wants a quick look from a terminal without writing a program.

List Effective Spend Limits, a beta Claude API endpoint, lists each member's effective spend limit and period-to-date spend. One curl command is enough:

```bash
curl https://api.anthropic.com/v1/organizations/spend_limits/effective \
    -H 'anthropic-version: 2026-10-21' \
    -H "Authorization: Bearer $ANTHROPIC_API_KEY"
```

This is a GET request with no request body and no query parameters. The key travels as a Bearer token in the `Authorization` header, and the `anthropic-version` header is `2026-10-21`. With no `limit` parameter, a page covers at most 20 members, so Marcus may need further pages for a full list. The endpoint supports Claude Enterprise organizations only, not Claude Console organizations.